**`limited` networking and the 400 error on web tool domains**

`limited` networking in a Claude Managed Agents (beta) environment ties each enabled web tool's `allowed_domains` to the environment's `allowed_hosts`. If a domain entry lies outside the host list, creating a session fails with a 400 error. A session update that adds such an entry fails in the same way. Deployments are the exception: a session that a deployment starts, whether on its schedule or through a manual run, is created anyway, and the tool returns nothing from hosts outside `allowed_hosts`.